A developer at a media company installed a marketplace plugin whose MCP server runs as a local process. It won't start in his Code sessions, so he asks the help desk to add it to the approved list. The company runs Claude Desktop on 3P with `allowedPluginMcpServers` set.

The help desk can't solve it that way. `allowedPluginMcpServers` admits servers from marketplace plugins and user-installed plugins only when their URL matches an entry. While the key is set, no local (stdio) server from such a plugin is admitted, whatever the list holds.

An empty list is the strictest form:

```json
[]
```

With that value, a Code session admits none of those plugins' servers, remote or local. An administrator can use it to keep out every server from marketplace and user-installed plugins.